**Q: Just got my first web search reply back from the Claude Messages API and it's a lot of JSON. How do I see that it finished, what it looked up, and how many searches ran?**

Three spots answer that. A completed direct search can end with `stop_reason: "end_turn"`. The search terms are in `input.query` of the `server_tool_use` block named `web_search`, for example `"query": "claude shannon birth date"`. The search count sits in `usage`, beside the token counts:

```json
"usage": {
  "input_tokens": 6039,
  "output_tokens": 931,
  "server_tool_use": {"web_search_requests": 1}
},
"stop_reason": "end_turn"
```

Here one search ran. A `stop_reason` of `pause_turn` would instead mean that the API paused a long-running search turn and a follow-up request is needed.